`claude-make-data-folder.exe` creates the application-data directory for a user with no data yet in Claude Desktop on third-party (3P) 7.37095.0 or later, on Windows 10 version 21H2 or later and Windows Server 2022, except with the Microsoft Store package. If endpoint security software blocks the program, the app still opens. It keeps that user's data inside the app package, under this folder:

```
%LOCALAPPDATA%\Packages\Claude_pzs8sxrjxfjjc\
```

Allowing the program later doesn't move that data.